**Q: I was in bypass mode, hit `←`, dispatched a new task, and got "Bypass permissions was requested at launch and ignored". I already accepted the disclaimer, so why?**

The cause is where your acceptance is stored. When you open Claude Code's agent view (research preview) with `←` from a session in `bypassPermissions` mode and the new background session takes its mode from that session, it can start in Manual mode instead, showing `Bypass permissions was requested at launch and ignored`. This happens when your acceptance of the bypass disclaimer exists only in `.claude/settings.local.json` or in a `--settings` file.

You have two options: continue working in Manual mode, or add that acceptance to `~/.claude/settings.json`. Bear in mind that `bypassPermissions` lets a session you aren't watching act without approval.